**A source value that cannot be written by hand**

Every plugin entry in a Claude Code marketplace file has to point at a real plugin source. One value resembles a type name but exists only as a placeholder at parse time, and the following entry is therefore invalid:

```json
{ "name": "my-plugin", "source": { "source": "unsupported" } }
```

Checking this `marketplace.json` with `claude plugin validate` produces an Error, not a Warning, stating that the value "cannot be authored". The placeholder's name is `unsupported`.